**Pull request description: refusal handling for the nightly summary worker**

*Service:* Python, Claude Messages API, Claude Opus 5.5.

**Why.** Our web endpoint already handles classifier refusals, the successful responses that come back with `stop_reason` set to `refusal`. The nightly worker and its retry handler don't. Background workers and retry handlers are request paths in their own right, and each needs its own fallback, meaning a retry of the refused request on another model.

**What changes.** The old worker read a cached, shared flag to decide whether to fall back. A setting like that can drift, leave a request without fallback, and raise no error while doing so. The best practice is to set fallback on the request, so the fallback model is now an argument of every call.

```python
import logging
import anthropic

client = anthropic.Anthropic()
log = logging.getLogger("worker")

def summarize(messages, model, fallback_model):
    response = client.messages.create(
        model=model, max_tokens=1024, messages=messages
    )
    if response.stop_reason != "refusal":
        return response
    log.info("refusal model=%s", model)

    retry = client.messages.create(
        model=fallback_model, max_tokens=1024, messages=messages
    )
    if retry.stop_reason == "refusal":
        log.info("refusal model=%s", fallback_model)
        return None
    log.info("fallback_served model=%s", fallback_model)
    return retry
```

Both the worker's main loop and its retry handler now call `summarize`.

**Monitoring.** Our error-rate chart won't show refusals, because they aren't errors. The code writes one log line per refusal and one per response that the fallback model served. A new alert watches the difference between those two counts.

**Not in this change.** This hand-written retry doesn't yet redeem fallback credit, which avoids paying for a second cache write.